**Q: If I read a Claude Tag Bundle's repositories, edit the lists and post them back, could I accidentally drop access that the read never showed me?**

Generally not. The Claude API's beta Update Bundle Repositories endpoint leaves alone any access that a read of the Bundle's repositories doesn't return.

One case breaks that rule. Adding a wildcard entry of the form `owner/*`, such as `acme-labs/*`, removes access to a repository in that GitHub organization that Claude's GitHub App no longer reaches. So if you add an `owner/*` entry, expect access to such unreachable repositories under that owner to disappear, even though the read never listed it.